**154 tasks, one fixed seed**

Fifty letters, 54 quotes and 50 pre-screens add up to the 154 tasks of the auto-claims eval used by the latency cookbook in the Claude Cookbooks. Their answer keys can all be derived from the policy manual plus the material of the task itself, because a solver applying the manual's rules computed each one. Generation happened a single time, from a fixed seed noted in `meta.json`, and nothing new is generated when the tasks are loaded. The tasks sit in the `data/final/` folder of the `desk_agent` package.